`web_fetch`, the tool that reads pages on self-hosted Claude Managed Agents, won't retrieve a URL whose only appearance is in a system prompt, a file or an MCP tool result. None of those three places qualifies as an origin for a fetchable URL. User messages do qualify, so sending the same URL in a user message lets the agent fetch it, subject to the domain restrictions in force.